An Etsy seller who is about to run a sale may want to know in advance which listings would lose money, what each listing would earn once Etsy fees and the seller's costs are subtracted, and how far a discount can be pushed. Entering the planned discount answers those three questions in a plugin from the Claude marketplace. Its name is Sale & Profit Check for Etsy.